After a round of clearing with default settings, Claude can still see which parameters it sent to a tool, but the output has been swapped for placeholder text saying it was removed. That is how tool result clearing (`clear_tool_uses_20250919`) behaves in the Claude API's beta context editing feature. A developer who also wants the tool calls themselves gone, parameters included, has one option to change: `clear_tool_inputs`, set to `true`.